**Q: We have about 10 skills that only make sense for marketing. I figured I'd add them in Organization settings > Plugins & skills and pick the marketing team as the audience. Is that how it works in Claude?**

Not quite. A skill provisioned directly through Organization settings > Plugins & skills goes to everyone in your Claude organization. To limit skills to certain users, you need an Enterprise plan and a plugin, which here acts as a bundle for the skills. Add your 10 marketing skills to a plugin, then assign that plugin to the marketing group. Members of that group see the skills, and people outside the group don't.